`git.private_hostnames` supplements `git.allowed_hostnames` and doesn't replace it. In self-hosted Claude Managed Agents, a Git hostname goes in both settings when two things are true: it resolves to a private address, and you control its DNS records. Write the `git.private_hostnames` entry with no port. If another party controls those DNS records, this setting isn't the one to use, and the host's IP address goes in the allowed list and in repository URLs.